**Which Claude model answers the insurance customers, and where is it set?**

Requests from Anthropic's Python customer support chatbot go to `claude-opus-5-6`. That ID is not written in the class that calls the Claude API. It is kept in a separate module, next to the system prompt value, the tool definitions and the quote function, and the chatbot module pulls in all four with a single import.

```python
# config.py
MODEL = "claude-opus-5-6"

# chatbot.py
from config import IDENTITY, TOOLS, MODEL, get_quote
```

The module holding the settings is `config.py`, and the constant for the model ID is `MODEL`.